On a laptop, the script that collects bulk-generated part descriptions for a bicycle shop runs cleanly. On the shop's old back-office server, which has Python 3.9, it stops with a syntax error at the line `match result.result.type:`.

The interpreter version is the cause. Branching on a Message Batches API outcome with `match/case` needs Python 3.10 or newer. On earlier versions, an `if/elif` chain over the same four result types does the job with the Anthropic Python SDK:

```python
for result in client.messages.batches.results(message_batch.id):
    kind = result.result.type
    if kind == "succeeded":
        print(result.custom_id, "done")
    elif kind == "errored":
        print(result.custom_id, result.result.error.error.type)
    elif kind == "canceled":
        print(result.custom_id, "canceled")
    elif kind == "expired":
        print(result.custom_id, "expired - resubmit")
```

The call that reads the batch's results from Claude stays identical, and only the branching syntax changes. Moving the server to Python 3.10+ would let the `match/case` version run as written.